**Billing account (Claude for government)**

A billing account in Claude for government is the funding pool that pays for one or more organizations in a tenant. When an organization's people are on self-managed seat tiers, their usage draws directly from the billing account's balance. Anthropic is the party that adds credit to the account. Because one account can fund several organizations, it does not necessarily belong to a single organization.